**Q: Does an S3 bucket have the same waiting period as Cloud Storage before I finish connecting it? What's the last step anyway?**

The 10-minute wait is for Google Cloud Storage, where the grants need that time to take effect. For either cloud, first get your customer's confirmation that they ran the setup for their Enterprise Frontier Safeguards (EFS) bucket. Then finish the connection on Claude Platform: click **Test setup** in the Claude Console, or activate the bucket with the Admin API as you would your own. With Amazon S3, you go from the customer's confirmation to that step. With Google Cloud Storage, wait 10 minutes after the confirmation, then test or activate.